For a help-desk product in Go, an engineer has been matching tool names in a hand-written switch statement and calling his search function himself. He wants to hand the function to the SDK as something it can execute.

The Claude Go SDK's beta tool runner, which runs tools whenever Claude calls them, accepts tools built with `toolrunner.NewBetaToolFromJSONSchema`. It takes a name, a description and a handler, and returns the tool plus an error. The handler receives a context and a typed input, here his own `SearchDocumentsInput` type with a `Query` field.

```go
searchDocuments, err := toolrunner.NewBetaToolFromJSONSchema(
	"search_documents",
	"Search documents for relevant information.",
	func(ctx context.Context, input SearchDocumentsInput) (anthropic.BetaToolResultBlockParamContentUnion, error) {
		return anthropic.BetaToolResultBlockParamContentUnion{
			OfText: &anthropic.BetaTextBlockParam{
				Text: fmt.Sprintf("Found 3 documents matching: %s", input.Query),
			},
		}, nil
	},
)
if err != nil {
	log.Fatal(err)
}
```